`./workshop breakout freeform` is the command that runs the Freeform ("Build Your Own") breakout in Anthropic's agent-sdk-workshop repository. It is issued from the root of the repository:

```bash
./workshop breakout freeform
```

Freeform is the workshop exercise with no pre-selected tools or prompt, where participants build an agent for their own use case by filling in `config.py`. The same command is used to run the agent again after each change.